During code review, Diego notices that a teammate's invoice-parsing tool returns `isError: true` for unreadable files, and the MCP server then sets the background job's status to `failed`. The choice seems natural, since the parsing did not work.

It breaks a rule of the MCP Tasks Extension. In SEP-2663 (Final status, created 2026-04-27), the `failed` status MUST NOT represent non-JSON-RPC errors, and a tool result that completed with `isError: true` is the named example. Errors within a protocol method result MUST use the `completed` status, with the error details placed in the `result` field. The rule keeps a strong separation between protocol-level faults, which use `failed`, and other faults.

Diego asks for the unreadable-file case to finish as `completed`, with the tool result, including `isError: true`, under `result`. He notes that SEP-2663 is a historical record and that the current MCP specification is authoritative.